A procurement specialist at an insurance broker learns that the engineers want to start using a second route to Claude through AWS tomorrow morning. The company already has discounts through a private offer on Amazon Bedrock, and she wonders whether the paperwork can be sorted out after they begin.

Anthropic's advice is to sort it out first. Customers with an existing Bedrock private offer should contact their Anthropic or AWS account executive before getting started with the Claude Platform on AWS, to ensure that their discounts are applied correctly. The timing matters because discounts cannot be applied retroactively to usage incurred before a Claude Platform private offer is accepted. If the engineers began using the Claude Platform on AWS before that acceptance, the discounts could not be applied to that early usage afterward.